The `cold-call-prep` skill in the Law Student plugin of Anthropic's claude-for-legal repository runs its drill, Step 3 of its workflow, on the `socratic-drill` pattern. Claude is instructed to put one question to the student and wait for an answer before doing anything else. If the answer is both right and well-reasoned, Claude acknowledges it and goes on to the next question. The questions come from the 6 to 10 that the skill predicts for the assigned case.